Giving self-hosted Claude Managed Agents sandboxes public internet access has a side effect on Kubernetes: code in a sandbox could also contact the cluster's API endpoint, whose address is usually public. On GKE, `gcloud container clusters describe my-cluster --format 'value(endpoint)'` reveals that address once `my-cluster` is replaced with your cluster's name. To block it, enter it in the sandboxes chart's values under `egress.clusterCIDRs`, as in this excerpt where `203.0.113.10` stands for the endpoint:

```yaml
egress:
  mode: publicInternet
  clusterCIDRs:
    - 203.0.113.10/32
```